**Can I fire off the idle-time resets the moment I hit pause, so they're done and I can unpause whenever?**

That's the wrong moment. On a self-hosted Claude Managed Agents server, the pause response can show a `status.type` of `pausing`, and idle time can keep counting while the agent stays paused. Follow this order:

1. Wait until the agent's status is `paused`.
2. When you're ready to unpause, send an update session request with no changes to each idle or `paused` session, as an administrator.
3. Unpause right after.

If you skip the reset, a session past its idle limit can lose `/workspace` soon after the unpause. On Docker Compose, that can happen at the next check, which runs hourly or at a restart.